# Meeting SDK Bots on Linux: An Introduction

The GitHub repository anthropics/knowledge-work-plugins contains a partner-built Claude plugin for Zoom, meant for planning, building and debugging Zoom integrations. Under its meeting-sdk skill sits a guide titled Meeting SDK Bot (Linux), which teaches how to build resilient bots that enter Zoom meetings through the Zoom Meeting SDK as visible participants.

Visibility is the defining trait of this kind of bot. The guide describes Meeting SDK bots as real participants whose names appear in the participant list. From that position they can reach raw audio and video data, which they may record, transcribe or hand to AI processing.

The guide names four situations that suit the approach. The first is a need to show up in the participant list. The second is a wish to use meeting features such as chat and reactions. The third is a need for local recording control, and the fourth is that you are processing your own meetings or have user consent. When the goal is invisible, read-only access, the guide sends the reader to an RTMS bot, a separate way of accessing Zoom meetings that has its own example page.

A Meeting SDK bot moves through five stages in the guide's architecture:

1. **Pre-join:** calls to the Zoom REST API.
2. **Join with retry:** repeated attempts to enter the meeting.
3. **Start raw recording:** turning on access to unprocessed media.
4. **Process media streams:** handling the incoming audio and video.
5. **Mid-meeting connection monitoring:** detecting disconnections and reconnecting.

The second and fifth stages account for the word "resilient", since both handle failure by retrying up to a limit.